A platform engineer has to provide shared storage for a series of protein design jobs. Her cluster may not offer storage that several nodes can write to at once, and she has no idea how much space to allocate.

In Route B of Binder Gauntlet, Anthropic's miniprotein binder design plugin, every Kubernetes job mounts one PersistentVolumeClaim at `/work`. If the cluster has a ReadWriteMany storage class, the claim goes there, and pods may then land on any GPU node. If not, she uses ReadWriteOnce and pins every pod to one GPU node with a `kubernetes.io/hostname` selector, which the cluster README says is fine for a first run. As for size, tens of gigabytes is enough on the condition that the model weights are baked into the container image. The file `workspace.example.yaml` shows the volume's shape.